**Q: I assumed stage 1 of the Claude Security attack-surface-analysis skill would compile my project, run it, and hunt for vulnerabilities. Is that how it works?**

No, on both counts. The Default Attack Surface Reduction stage of the attack-surface-analysis skill, in Anthropic's Claude Security plugin for Claude Code, tells Claude that nothing of the target is built or run. It also says: "Never reach out to the internet for any reason." Bug hunting is not its purpose either. The stage looks for code that is reachable in the default configuration but unused by default functionality, so that the code can be gated. Claude may come across individual vulnerabilities during that work, but the stage treats them as a byproduct, not the goal.